**Q: Is a Claude Managed Agents session just a token bill like any Messages API call? Our agents mostly sit in long sessions, so I want to be sure.**

No, there is a second meter. Claude Managed Agents bills on two dimensions: the tokens a session consumes and the session's runtime. Tokens are charged at the normal per-model rates. Runtime costs $0.08 USD per session-hour and accrues only while the session's status is `running`, so time spent `idle` while it waits for your next message is not counted.

One exception matters if you use Amazon Bedrock. AWS bills Claude Managed Agents usage there, and Anthropic's published Managed Agents rates don't apply, so don't use them to predict a Bedrock invoice.